New tokens `xoxp-new-...` and `xoxe-1-new-...`, with an expiry of `2026-05-15T00:00:00Z`, have come back from an OAuth refresh, and the credential in a Claude Managed Agents (beta) vault (the store for MCP server credentials) has the old values. Put the new ones in an array that repeats the `mcp_oauth` type and nests the refresh token under `refresh`. The PHP call that rotates the credential is `$client->beta->vaults->credentials->update`.

```php
$rotated = [
    'type' => 'mcp_oauth',
    'access_token' => 'xoxp-new-...',
    'expires_at' => '2026-05-15T00:00:00Z',
    'refresh' => ['refresh_token' => 'xoxe-1-new-...'],
];

$client->beta->vaults->credentials->update($credential->id, vaultID: $vault->id, auth: $rotated);
```